**Machine still down when the morning report runs. What does breakdown-to-next-report put for the duration? Zero?**

Null, never zero. In the downtime record used by this Claude for Manufacturing skill, `duration_minutes` stays null for as long as the machine is down. The reason is sorting: the downtime log is ranked by minutes, and a zero would place an outage that is still going on at the very bottom. When the report runs during an ongoing stoppage, three things happen. The record carries the null duration, it leads the report's exceptions, and it is left out of the minutes ranking, with that exclusion stated so the reader knows why it isn't there.